Samira automates team setup at an architecture firm. Her TypeScript provisioning job already builds most of a new team's Claude configuration, but one step is still a shell command with a pasted URL that adds a target record. She wants that step inside the job.

The Anthropic TypeScript SDK can create a target on a Claude Tag bundle with a beta method. A bundle is an organization-level Claude Tag resource, and targets are among the resources nested under it.

```ts
const target = await client.beta.organization.claudeTag.bundles.targets.create(
  bundleID,
  { ...params },
);
```

In the call, `client` is the SDK client, `bundleID` identifies the parent bundle and `params` stands for the request parameters. The SDK sends POST /v1/organizations/claude_tag/bundles/{bundle_id}/targets and returns a `BetaClaudeTagBundleTarget`. Samira should note that `bundles.targets` has no `update` method for editing the record afterwards.